**I don't have analytics access. Can I still prove our gateway passes the user profile ID through to the Claude API?**

You can, with a pair of requests. Send one through the gateway with a deliberately malformed ID, such as `not-a-profile`. Then send the identical request with a real `uprof_` ID.

If the first returns a `400` and the second succeeds, the API reads the ID on that path. If the malformed one succeeds, it doesn't. Repeat the pair on each code path, because the result only covers the path you tested.

For an overall figure, ask your Anthropic account team what share of your end-customer requests carry a user profile ID.